**Smallest possible fix for dense output**

*Claude Fable 5.1, onboarding emails, walls of text. Want a one-liner. System prompt, I assume?*

Try this sentence, which tends to work:

```text
Please remove all mannered prose.
```

A user message is the preferred spot for it, and the system prompt is the alternative. The symptom is a known difference: in some cases Claude Fable 5.1 writes more densely than Claude Fable 5, with longer sentences and fewer paragraph breaks, although it uses few stock phrases and little unexplained jargon.

"Mannered prose" means metaphor and flourish standing in for direct statement. A longer version of the instruction spells out that definition with examples and tells the model to use a literal phrase when one is available.